Once a quarter, a platform administrator at a trading-analytics firm reviews how the company's blockchain endpoints are protected. This time he has to see what is in place, change some settings, add one new rule and retire an old one that no longer applies.

Four tools in the QuickNode connector for Claude cover security controls. `list-endpoint-security` shows an endpoint's security setup, which is where his review begins. `update-endpoint-security-options` changes the security options on an endpoint. Individual rules are handled by a pair of tools: `create-security-rule` adds one and `delete-security-rule` removes one. QuickNode's Claude marketplace listing counts configuring security controls among the tasks a user can do from natural language, so the administrator states each change to Claude in plain sentences.